**Q: Minimal working example of a Zod tool with Claude in TypeScript?**

With the Anthropic TypeScript SDK, define the tool using the beta helper `betaZodTool`, then hand it to the tool runner:

```ts
import { betaZodTool } from '@anthropic-ai/sdk/helpers/beta/zod';
import { z } from 'zod/v4';

const weatherTool = betaZodTool({
  name: 'get_weather',
  inputSchema: z.object({
    location: z.string(),
  }),
  description: 'Get the current weather in a given location',
  run: (input) => {
    return `The weather in ${input.location} is foggy and 60°F`;
  },
});

const finalMessage = await anthropic.beta.messages.toolRunner({
  model: 'claude-sonnet-5-6',
  max_tokens: 1000,
  messages: [{ role: 'user', content: 'What is the weather in San Francisco?' }],
  tools: [weatherTool],
});

console.log(finalMessage.content);
```

Here `anthropic` is your client instance. Note that `z` is imported from `zod/v4`. The `inputSchema` describes the tool's input, and `run` is the function that the runner invokes automatically. Awaiting `anthropic.beta.messages.toolRunner()` gives you the final message.